Amazon EventBridge Scheduler is the AWS service that can start sessions on a schedule for Claude Managed Agents on Amazon Bedrock, a beta that AWS operates and bills. It is one of three AWS services the offering works with. The other two have different jobs: Amazon Bedrock AgentCore Runtime runs an agent's built-in tools in your AWS account, and Amazon Bedrock AgentCore Gateway gives agents their MCP tools.